Ghost accounts are seats provisioned under the wrong email during a Ping Identity SSO/SCIM email mismatch in a Claude Enterprise or Console organization. After the mapping is fixed and a full sync completes, contact Claude's Support team to deprovision them; if they occupy all contracted seats, new logins fail. Support also removes rogue free accounts, the personal Claude accounts people may have created by mistake if organization creation was not restricted. Once ghost accounts are gone, affected people may need to be re-invited or re-provisioned.